**Q: We're rolling claude.ai out to our marketing and sales staff on Claude Enterprise. I started at platform.claude.com to configure it. Is that the right site?**

Switch over to claude.ai. Using Claude apps such as claude.ai is what a Claude Enterprise organization is for, and you both set it up and manage it from Organization settings at claude.ai/admin-settings. The Claude Console at platform.claude.com manages a different kind of organization, the Claude Console organization, which is meant for building with the Claude API.

As for contents, a Claude Enterprise organization holds four things: members, chats, projects, and files. Your marketing and sales staff are its members, and their chats and projects are held in that organization.